Claude should see a command's error stream along with its normal output, so the application returns stdout and stderr together in the `tool_result`. Running that command calls for care, since the model wrote it and it counts as untrusted. The application confines it to a container, VM or restricted user, caps its time and resources, and records it in a log, with no command left unlogged. These rules govern the `{"command": "<string>"}` input of `bash_20250124`, the client-executed bash tool in the Claude API.